A graduate student studying long-running coding agents reads the guided tour in anthropics/riv2025-long-horizon-coding-agent-demo alongside the code, and finds a detail on which the two seem to disagree. He needs to decide which one to cite.

The Developer Onboarding Guide, the file `ONBOARDING.md`, settles the matter in its closing note. It says that it was generated from the codebase as of `2026-02-25` on branch `main`, so it describes the project as it stood on that date. The note continues: "If you find something that doesn't match reality, the code is ground truth — update this doc."

The student should therefore trust the code. The instruction to update the guide now has a limit, since the repository is archived: its README says no further updates will be made and that issues and pull requests will not be reviewed.